**The top-level `effortLevel` key in Claude Code settings**

A top-level `effortLevel` key sets a default effort level, the amount of reasoning, for every model in Claude Code. Put it in project, local or managed settings, or in the settings that you pass with the `--settings` flag:

```json
{
  "effortLevel": "high"
}
```

The user settings file behaves differently. There, Claude Code ignores a top-level `effortLevel` for Opus 5.5, Sonnet 5.5, Haiku 5.5, Fable 5.2 and newer models.